Tourists renting bicycles use a PHP booking assistant in which Claude (claude-opus-5-6) checks which docks have bikes free. The dock service sometimes times out. The developer notices that the loop carries on after such an exception, and wants to read the error text and replace it with something clearer before Claude gets it.

That behavior comes from the PHP SDK's tool runner, the beta helper that runs tools and manages the conversation. When a tool's `run` closure throws, the runner catches the exception and automatically sends it to Claude as a tool result marked `is_error: true`. The result carries the exception's message without the full stack trace.

The PHP runner does not currently expose tool results before it appends them, so there is no built-in point at which to look at one. Inspecting or replacing the error content calls for the manual `pushMessages()` pattern.